A developer typing a chat history for the Claude API in TypeScript might begin by declaring an interface with `role` and `content` fields. That declaration should be skipped, because the SDK already defines the shape. The same holds for other API structures: reach for the built-in types in `@anthropic-ai/sdk`, such as `Anthropic.Tool`, `Anthropic.Message` and, for history entries, `Anthropic.MessageParam`.

```typescript
// SDK type, with no hand-written equivalent
const history: Anthropic.MessageParam[] = [];
history.push({ role: "user", content: "What's my name?" });
```